Progressive disclosure, as Agent Skills on Claude Platform use the term, means that Claude takes in a Skill's content in stages. Metadata (`name` and `description`) is always loaded. Instructions (the `SKILL.md` body) arrive when the Skill is triggered. Resources (bundled files) come in as needed. The effect is that, at any given time, the context window is occupied only by content that is relevant. A Skill is a directory on a virtual machine's filesystem, which is what allows the staged loading.